One check belongs on the list before switching to Claude Opus 5.6: whether the platform that serves your requests has fast mode for this model. If it doesn't, asking for fast mode causes the request to return an error. Both the Anthropic managed and the Google managed versions of Claude Models on Google Cloud have it for Claude Opus 5.6. The setting to look for in your code is `speed: "fast"`.